**`runHTTP` in the mcp-builder complete example**

`runHTTP` serves the example MCP server over streamable HTTP for remote use in the mcp-builder skill's Node/TypeScript guide (anthropics/skills, for projects already on v1 of `@modelcontextprotocol/sdk`). It builds an Express app with JSON parsing and handles POST requests on `/mcp`, creating a new transport inside each request:

```typescript
const app = express();
app.use(express.json());

app.post('/mcp', async (req, res) => {
  const transport = new StreamableHTTPServerTransport({
    sessionIdGenerator: undefined,
    enableJsonResponse: true
  });
  res.on('close', () => transport.close());
  await server.connect(transport);
  await transport.handleRequest(req, res, req.body);
});
```

The transport is closed when the response emits `close`.